**Q: I'm new to Claude Code and got "Unable to read managed policy settings." Nothing in it mentions timing out. Is there something I can do, or is this an IT thing?**

It depends on whether you administer the machine. The error means a managed settings source that your organization deployed exists but couldn't be read, and no other admin source supplies a policy. When the message says neither `Reading them timed out` nor `The read did not finish`, the fix belongs to the administrator.

If that's you, look at the last line, which has the form `Detail: <source>: <reason>`. Fix the problem it names so the deployed source can be read, or remove the source. If you aren't the administrator, send them the message.